**I was following the SPIFFE instructions for Claude API federation and they keep mentioning SPIRE Agent. Our Kubernetes cluster has never had SPIRE. Must I install it first?**

Installing SPIRE isn't required. The SPIFFE path for Workload Identity Federation (WIF) assumes an existing SPIFFE deployment that issues JWT-SVIDs, the signed JSON Web Tokens carrying a workload's SPIFFE ID. A cluster without SPIRE can skip that path and authenticate to the Claude API with its native projected service-account tokens instead.

You are still using WIF, which accepts short-lived identity tokens from your own identity provider; only the kind of token differs. Switch to the guide "Use WIF with Kubernetes," which covers self-managed clusters. The SPIRE examples are meant for places where SPIRE Agent runs, whether Kubernetes pods, virtual machines, or bare-metal hosts.